`gcloud kms keys versions enable` is the fix when a disabled key version stops a customer-owned Google Cloud Storage bucket from working under Enterprise Frontier Safeguards (EFS, in beta on Claude Platform). If the key version is scheduled for destruction, run `restore` first and enable it afterward. For any failure other than changed grants or settings, a deleted custom role, or a disabled key version, contact your Anthropic account team.